The `Referer` header is what to investigate when an MCP App in Claude (an interface that a connector displays with a tool call) works on desktop and web but breaks on iOS. If scripts, images, or API data fail to load only there, check whether the server, the content delivery network (CDN), or the web application firewall (WAF) grants access based on `Referer`. WebKit on iOS leaves that header off cross-origin subresource requests, so a rule that demands it turns those requests away.